**Q: We don't have a data room or board portal hooked up. Is it true the corporate-legal plugin still works without those?**

That's true. Anthropic's corporate-legal plugin can work with virtual data rooms (Intralinks, Datasite, Box), board portals (Diligent, BoardEffect), document storage and Slack, but none of them is required. Its cold-start-interview skill has Claude tell users: "You don't need all of these. Core features work with file access alone." When a feature depends on a connector you haven't set up, it falls back to a manual alternative instead of failing silently, and setup tells you what that alternative is.